**Claude's response contains a `wait` call plus a call to my search tool, and a build is still running. Should I pause until the build finishes before replying?**

Reply now. With async tools on the Claude API, one message answers every call in a response, so holding the wait call (leaving it unanswered for a while) would also delay the search tool's first result. The same applies when the other call is a server tool call or an MCP connector call with no result.

Skip the hold as well when no call is running, since nothing could arrive. In every other case, hold the wait call until the first of these happens: a running call has a result to send, the user sends a message, or the time limit passes.